**My plan was to pass `model` and `system` at the top level of each session request in Claude Managed Agents, so every run could differ. Right approach?**

Not quite. Under the `managed-agents-2026-04-01` beta, `model`, `system` and `tools` are top-level fields of the agent, which you create with `POST /v1/agents`:

```json
{
  "name": "Code Reviewer",
  "model": "claude-opus-5-6",
  "system": "You are a senior code reviewer. Be thorough and constructive.",
  "tools": [
    {
      "type": "agent_toolset_20260401",
      "default_config": { "permission_policy": { "type": "auto" } },
      "configs": [
        { "name": "web_fetch", "enabled": false },
        { "name": "web_search", "enabled": false }
      ]
    }
  ]
}
```

Per-run variation is still possible. When you start a session with `POST /v1/sessions`, use the `agent_with_overrides` form of its `agent` field to override those settings. The override applies to that one session only, and the agent must already exist before you start it.